**Fixed-length text pieces that share characters**

To cut text into 150-character pieces where each new piece repeats the last 20 characters of the previous one, a loop can track a start index, cap the end index at the text length with `min`, and step back by the overlap unless the end was reached. On a long text, the first piece is `text[0:150]` and the second begins at index 130. For Retrieval Augmented Generation (RAG) with Claude on Vertex AI, this Python function is `chunk_by_char`:

```python
def chunk_by_char(text, chunk_size=150, chunk_overlap=20):
    chunks = []
    start_idx = 0
    while start_idx < len(text):
        end_idx = min(start_idx + chunk_size, len(text))
        chunk_text = text[start_idx:end_idx]
        chunks.append(chunk_text)
        start_idx = (
            end_idx - chunk_overlap if end_idx < len(text) else len(text)
        )
    return chunks
```